As a JSON object, a Claude API `search_result` content block packages one piece of content that a developer retrieved, so that Claude can cite it. Its four required fields are `type`, which must be `"search_result"`; `source`, a string naming where the content came from; `title`, a descriptive string; and `content`, an array of text blocks. None of the four can be omitted.

```json
{
  "type": "search_result",
  "source": "https://docs.example.com/returns",
  "title": "Returns Policy",
  "content": [
    {"type": "text", "text": "Unopened items can be returned within 30 days."}
  ]
}
```